**I booked time with our product owner to go over the proposed inputs for our Claude app's eval. What belongs on the agenda?**

Start with the owner reading the actual cases. A summary of them is no substitute. Then ask three questions:

1. Are these inputs representative of what the app really sees?
2. Which obvious cases are missing?
3. Which included cases don't matter?

One more item applies if the inputs were sourced from production data: have the owner confirm that they are comfortable with this exact set living in the repo. If they raise an objection, fix it and show them the set again before you move on.